**Design note: checking 30 inspection reports against one cached manual**

The app asks Claude Opus 5.5 to check 30 fire inspection reports against a long safety manual, with one Claude API request per report. The manual never changes, so we use prompt caching. The cached text, from the start of the request through the block marked with `cache_control`, is called the prefix.

**Request shape (Python SDK).** We write `system` as a list of text blocks and mark the last one. The report differs each time, so it goes in `messages`, after the marker.

```python
response = client.messages.create(
    model="claude-opus-5-5",
    max_tokens=4096,
    system=[
        {"type": "text", "text": "You check reports against the manual."},
        {"type": "text", "text": MANUAL,
         "cache_control": {"type": "ephemeral"}},
    ],
    messages=[{"role": "user", "content": report}],
)
```

**Send order.** The cache is empty at the start. For the first request, the API processes the entire prompt and writes the prefix as Claude starts replying. That is the earliest moment another request can read the manual from the cache. We therefore send one report first and release the other 29 once Claude has begun its reply.

**Pacing.** Under default settings the cache expires five minutes after the start of the most recent request that used it, and a read restarts the five minutes. After a write at 9:00, requests starting at 9:04, 9:08 and 9:12 would all read the cache. A pause longer than five minutes would make the next request write the manual again.

**Cost.** The write carries an extra charge, but one read is enough to come out ahead, and up to 29 reads add to the saving. A job with a single report would pay for the write and save nothing.